Whether a developer needs a beta header to filter the hosts Claude's web tools visit depends on the API. Setting `allowed_domains` or `blocked_domains` on `web_search` or `web_fetch` in a Messages API request has no listed header requirement. Setting the same fields on the agent toolset in Managed Agents does have one, and the feature's status in that API is Beta. The required header value for Managed Agents is `managed-agents-2026-04-01`.